**`chat_message.submit` in the Zoom Chatbot API form pattern**

`chat_message.submit` is the webhook that an integration receives when a form inside a card is submitted through the Zoom Chatbot API. The team-chat skill of the partner-built Zoom plugin for Claude (GitHub repository anthropics/knowledge-work-plugins) makes it the middle step of a three-step pattern:

1. Send a card with form fields.
2. Receive the `chat_message.submit` webhook.
3. Validate the inputs and respond with an updated card or a confirmation message.